**Q: Our new combination of parts runs faster than anything we had before. That's enough for a novelty green flag in the ip-legal invention-intake screen, surely?**

Speed alone doesn't settle it. The `/ip-legal:invention-intake` skill in Anthropic's claude-for-legal repository notes that "faster," "smaller," and "cheaper" results are sometimes unexpected and sometimes obvious. For a new combination, the green flag (✓) requires an unexpected result, not a merely additive one. The novelty screen has two other green flags. One is a new mechanism, meaning a new way of doing the thing rather than a new application. The other is solving a problem the field had not solved, where the disclosure explains why prior approaches failed and how this one doesn't.